**Our agent has a custom `get_orders` tool plus code execution. Which calls does my server have to answer?**

Only `get_orders`. That is a client tool, meaning your application runs it and replies with a `tool_result` block. Claude's code execution tool works differently: the API runs each command server-side and hands the output to Claude within the same Messages API request. You never execute that code, and you never send a `tool_result` for it.

Your mix does trigger the one exception in timing. When Claude calls a client tool alongside code execution, the API returns the code execution call without its result. Don't fill that gap yourself. Send back the `tool_result` blocks for `get_orders`, and the code execution result arrives in a later response.